To reset a test setup, a karaoke-app developer removes each repository from Claude's access one request at a time. With forty entries, the reset is slow and tedious.

One call to Update Bundle Repositories is enough. In the Claude Tag API (beta, available only to Claude Enterprise organizations), a Bundle's repository list is cleared by an empty list or `null` in the JSON body:

```json
{"repositories": [], "read_only_repositories": []}
```

Send the client's own empty list: `[]` in most clients, `[]string{}` in Go and `List.of()` in Java. In the CLI, `--repository '[]'` clears write access and `--read-only-repository '[]'` clears read-only access. A list left out of the body doesn't change.

Clearing doesn't end the access that a removal leaves, such as write access from another of the session's Bundles, content that a running session already copied, or access the lists never show.